**Q: I thought the cowork-plugin-customizer search patterns were purely about product names like Jira or Figma, with nothing on how a team actually works. True?**

That's mistaken. The skill's `search-strategies.md` reference, in Anthropic's knowledge-work-plugins repository, has a team conventions category under "Finding Organization Values". It suggests two searches for finding an organization's conventions during plugin customization:

- "story points" OR "estimation"
- "workflow" OR "ticket status"

The reference also suggests looking for engineering process docs. Product names such as Jira and Figma appear in a separate group, "Finding Tool Names", so the file covers both the tools an organization uses and the conventions its teams follow.